**I've only heard of Qodo's pull request reviewer. Is that the only place Qodo uses Claude?**

No. Anthropic's customer story says Qodo deploys Claude across the software development lifecycle through four products. Qodo Aware helps teams understand unfamiliar codebases. Qodo Gen is an IDE extension that generates tests and finds bugs during development. Qodo Merge, the pull request reviewer, handles review when code is submitted. Qodo Command is a CLI agent for complex bugs. The story also describes Qodo Gen or Qodo Command as covering planning and code generation, with Qodo Merge taking over at pull request review.